**Repair the call, keep the refresh token**

A refresh rejected because of your own mistake costs the customer nothing. With Linked billing in the Claude Platform OAuth beta, no token is revoked when `auth.claude.com` returns a `4xx` that is neither `429` nor `invalid_grant`. Find the fault, fix it, and send the same refresh token. If the JWT that authenticates your app (the client assertion) was refused, the error is `invalid_client`, and its claims are what to compare with the required ones. If the request was wrong, expect something such as `invalid_request`.